To prove who you are on a cURL call that sets up a Google Cloud Storage bucket as customer-owned storage for the Enterprise Frontier Safeguards beta, store your `org:admin` access token in an environment variable and let the shell place it in the request. Anthropic's Admin API examples for Claude Platform name that variable `ANTHROPIC_AUTH_TOKEN` and send its contents as a Bearer credential in the `authorization` header.

```bash
export ANTHROPIC_AUTH_TOKEN="<your org:admin access token>"
# then add to each curl command:
# -H "authorization: Bearer $ANTHROPIC_AUTH_TOKEN"
```